**Every tool in the AngelList plugin for Claude comes as a get/list pair, doesn't it?**

No. Many do, such as `get_capital_call` with `list_capital_calls` and `get_firm` with `list_firms`, and there are two document tools, `get_document` and `download_document`. Apart from those, the tools shown in the plugin's Claude marketplace listing include six that appear without a counterpart:

```
get_me
get_rolling_fund
get_subscription
get_vehicle
list_assets
list_partners
```

Four of these appear only in get form, and two, `list_assets` and `list_partners`, appear only in list form. All belong to the same plugin, which is built on AngelList MCP and meant for fund managers querying their fund by prompt.